A developer at a clinical software firm asks the security lead to allow a looser way of running Claude's coding tool. His argument is that once Anthropic's health data agreement reaches a feature, the firm has no grounds to refuse it.

That reads too much into the label. In a Claude Enterprise organization with the HIPAA configuration applied, a Claude Code or Cowork feature marked "Covered" is one that the organization's Business Associate Agreement (BAA) with Anthropic applies to, so members can use it to process protected health information (PHI). Covered means only that. Whether to allow a feature, such as bypass permissions mode, remains the organization's own decision. The security lead can take the coverage value as the answer to the BAA question and still decide separately whether the firm permits the feature.